Enterprise admins who want to see and control which MCP servers may be used in their organization are one of the audiences of a Model Context Protocol authorization extension built on the company's identity provider (IdP). That extension is the one described in SEP-990, "Enable enterprise IdP policy controls during MCP OAuth flows", dated 2025-06-04. Since the proposal is preserved as a historical record, protocol changes after its finalization have to be looked up in the current specification.